A developer holding an .xlsx workbook, a PNG image and a .py script can upload all three for Claude to work on with code through the Claude API. The workbook counts as data, a group that also covers .xls, CSV, JSON and XML. The PNG belongs with images, along with JPEG, GIF and WebP. The script is text, like .txt, .md and .js files, among others. These are the supported upload types for the code execution tool.